Directing enrichment spend and outreach at prospects that actually fit is the goal behind one piece of advice for B2B lead generation inside Claude: start by assembling a precise list of companies. That recommendation comes from Enrichley, whose Claude marketplace plugin finds similar companies from one customer website and can then find decision-makers and work emails at those companies.